**"Yes, and don't ask again" doesn't save in Claude Code**

If your "Yes, and don't ask again" answer isn't saved and the failure survives restarts, check whether an empty, read-only file occupies the spot where a settings file should be. On Linux and WSL2, with sandboxing enabled and filesystem isolation on, each start makes the sandbox bind that file read-only once more. The file is a leftover sandbox mask file, and running `claude doctor` reports it as `Sandbox mask files left behind at write-deny paths`.